A support manager's team uses Claude with the company's Jira connection. She wants agents to look up tickets but not create them, and so far her only control is a note in the onboarding handbook.

On Claude Enterprise plans, connector permissions on a custom role control which connectors a role can use and which tools on those connectors. They are optional. An admin sets them by going to Organization settings > Roles, opening a role or clicking "Add role," and selecting the Connectors tab, next to Permissions.

For the support role, the admin sets Jira to Custom, its `search_issues` tool to "Needs approval," and every other Jira tool to "Blocked." These permissions only cover connectors that an Owner or Primary Owner has already added under Organization settings > Connectors, and role grants can narrow the organization-wide tool policy but not widen it.